`authorizationToken` is the named argument that sets a new GitHub token on a repository already mounted in a Claude Managed Agents (beta) session. It belongs to `$client->beta->sessions->resources->update` in the Anthropic PHP SDK, which also takes the resource ID and `sessionID`. The resource ID comes from listing the session's resources; here the repository is the first entry. At session creation the same value is spelled `authorization_token`, a snake_case key in the `resources` array.

```php
$listed = $client->beta->sessions->resources->list($session->id);
$repoResourceId = $listed->data[0]->id;

$client->beta->sessions->resources->update(
    $repoResourceId,
    sessionID: $session->id,
    authorizationToken: 'ghp_your_new_github_token',
);
```